When a team wants Claude Code deployment instructions that fit its own environment, it can get them by answering a short set of questions about that environment. The result is a tailored deployment guide. The tool that does this is the deployment wizard, found among the rollout planning resources on Claude Academy's page for setting up and governing Claude Code across an organization.